**A customer mentioned setting a "monthly spend limit" when connecting to our Linked billing app. Is that the same as the spend cap, and who has to follow the rules on it?**

Yes, they're one setting. In Linked billing (Claude Platform OAuth, beta), the approval page, where a person links their organization to your app, labels the spend cap a monthly spend limit. It restricts how much you, the app's developer, can bill that customer each month through your app.

The cap rules, such as the $50 USD ceiling while an app is in testing, in review, or not approved, apply to the person doing the linking. They apply equally to the customer's Admin and Billing members working in the Claude Console.